`createServer(): McpServer` is a server factory, the function that builds an MCP (Model Context Protocol) server and registers its tools in v2 of the MCP TypeScript SDK. The factory is passed to a serving function: `serveStdio` calls it once per connection, and `createMcpHandler` calls it once per HTTP request. In the example from Anthropic's mcp-builder skill, the upstream API client `apiRequest` is defined at module scope, outside the factory, so every server instance shares it.

```typescript
function createServer(): McpServer {
  const server = new McpServer({ name: "example-mcp-server", version: "1.0.0" });
  // registerTool calls go here
  return server;
}
```